The `local-agent-mode-sessions` folder holds the files that Dispatch, the retired Claude Cowork beta, left on a computer. On macOS it is inside `~/Library/Application Support/Claude`, and on Linux it is inside `~/.config/Claude`. Windows users find it by searching for `local-agent-mode-sessions`. The files stay there after the "Copy to project" and "Download files" options are removed, but Claude Desktop can no longer copy or download them at that point.